A freelance consultant is scoping a month of work for a sports league: some email automation, some Angular development, and a few API scripts, all around Form.io. She wants to see which parts Claude has dedicated material for.

The Form.io plugin for Claude includes these skills:

- formio-actions, a reference for configuring server-side actions.
- formio-angular, the Angular framework implementor.
- formio-angular-form, for embedding a form in an Angular application.
- formio-angular-resources, for adding, regenerating or repairing one resource NgModule.
- formio-api, the API reference.
- formio-application, the default "build me an app" orchestrator.

Matching her tasks to the list is direct. Email automation falls under formio-actions, the scripts under formio-api, and the front-end work under the three skills whose names begin with formio-angular.